What a hookify rule can inspect during a file change depends on the tool involved. The text being replaced is available for the Edit tool only, through the field `old_text`. The file's content is available for the Write tool only, through `content`. Newly added text is exposed for both Edit and Write as `new_text`, and the path of the file being edited is `file_path`. These four names are the hookify plugin's fields for file events, and they go in a condition's `field` key:

```yaml
  - field: new_text
    operator: contains
    pattern: KEY
```